**Why `blocked_domains` is not a security control**

`blocked_domains` (Java and PHP `blockedDomains`, C# and Go `BlockedDomains`) is a list on the Claude Managed Agents (beta) web tools that stops the hosts it names and their subdomains. Every other host is unaffected by it. Web archives, caches, mirrors and related domains that were not listed can still hand the agent the same content. To secure web search and web fetch, name the hosts you trust in `allowed_domains` and do not depend on `blocked_domains`.